**`compact_before_next_turn` (Ruby) and its TypeScript counterpart**

`compact_before_next_turn` is a method on the tool runner in the Claude Ruby SDK that lets the program decide when the conversation is compacted, meaning summarized. The TypeScript SDK's runner offers the same control as `compactBeforeNextTurn()`. Both are the alternative to an automatic token threshold when migrating to API version `2026-10-21`, where client-side compaction options are removed from these runners.

```ruby
runner.compact_before_next_turn
```

```typescript
runner.compactBeforeNextTurn();
```